**Q: I've used chat assistants daily for a long time. What would the agentic part of the Claude Academy science course add?**

The limit of chat, as AI Fluency for Scientists (beta) describes it, is that you direct every step, so the AI saves you time only while you are there. "Learn to work agentically" is the part of the course that moves past this. It shows how to hand over a whole workflow and how to know whether you can trust the result. You finish it with two things: a tested skill that does part of your work the way you would, and an agent that reports on your field every week.